A user profiles beta can reach the `anthropic-beta` header without your adding it: some SDK and CLI releases insert one when you call the beta namespace, such as Python's `client.beta.user_profiles` or `ant beta:user-profiles`. Claude API responses then omit `enforcement_status` and `enforcement_actions`. Switch to the non-beta entry point: `client.user_profiles` in Python, `client.userProfiles` in TypeScript, `client.UserProfiles` in C# and Go, `client.userProfiles()` in Java, `$client->userProfiles` in PHP, `client.user_profiles()` in Rust, and `ant user-profiles` in the CLI.